**In the Zoom plugin's Windows `TranscriptionManager`, `IsTranscribing()` turns true as soon as `StartTranscription()` succeeds, doesn't it?**

It doesn't. In this Video SDK example from the partner-built Zoom plugin in Anthropic's knowledge-work-plugins repository, `IsTranscribing()` returns the `m_isTranscribing` flag, and a successful `startLiveTranscription()` call leaves that flag unchanged. It becomes true only when the status callback reports `ZoomVideoSDKLiveTranscription_Status_Start` to `OnStatusChanged`:

```cpp
case ZoomVideoSDKLiveTranscription_Status_Start:
    std::cout << "Transcription started" << std::endl;
    m_isTranscribing = true;
    break;
```

The flag goes back to false in two situations: when the status is `ZoomVideoSDKLiveTranscription_Status_Stop`, or when `stopLiveTranscription()` returns success. The example also handles `ZoomVideoSDKLiveTranscription_Status_Connecting`, for which it logs "Transcription connecting..." without touching the flag.